# Where a sandbox's contents come from

An agent in Claude Managed Agents (beta) works inside a sandbox, an isolated workspace for commands and files. To do its job it needs tools to run, inputs to read and the capabilities configured for it. Who supplies each depends on whether the environment is a cloud environment or a self-hosted sandbox, in which your worker, a program on your infrastructure, executes the bash and file tool calls.

Software is the clearest case. A cloud sandbox arrives with runtimes and packages preinstalled. A self-hosted one starts from what the worker provides, so a script that calls an interpreter depends on your having put that interpreter there.

Inputs follow the same pattern. Cloud environments offer two session resources, `file` and `github_repository`, and Anthropic manages the mounting. A self-hosted sandbox gives up both. You stage the input files, and mounting the GitHub repository is your responsibility too.

The agent's own configuration behaves differently. Model, prompt and tools are set on the agent and not on the environment, and the agent definition carries over unchanged when you switch to self-hosting. Your skills and MCP servers carry over with it.

Memory stores depend on the platform. In general they carry over: Anthropic mounts them at `/mnt/memory/` in a cloud environment, and in a self-hosted sandbox they are downloaded to `/mnt/memory/` and synced by the worker. On Claude Platform on AWS and Claude Models on Google Cloud (Anthropic managed) they don't carry over, because only cloud environment sessions can use them there.